**Allowed characters when naming a tool for Claude**

Letters, digits, underscores and hyphens are the only characters permitted in the identifier by which Claude calls a custom tool, and its length must fall between 1 and 128 characters. A value such as `get_stock_price` fits the rule, which is written as `^[a-zA-Z0-9_-]{1,128}$`. This identifier is the mandatory `name` field of a custom tool in the Claude Messages API, and it shows up again in `tool_use` blocks. The neighboring `type` field can be left out, set to null, or set to `"custom"`.